Diego, a contractor on his first day with a client's codebase, asks for a cloud review against `staging`, a branch he never downloaded. He assumes he must fetch it by hand first.

With ultrareview in Claude Code, started by `/code-review ultra <branch>`, that step happens for him: a base branch that isn't in the clone is fetched from origin before the comparison. The review still needs a merge-base, a commit his branch and the base share. If Claude Code refuses with `Could not find merge-base`, the hint reads:

```text
<branch> was fetched from origin but shares no history with HEAD. If another branch is your real base, pass it explicitly (`/code-review ultra <branch>`)
```

When Claude Code can't tell whether the clone is shallow, meaning it lacks full history, it suggests `git fetch --unshallow origin` instead. Before v2.1.221, the hint suggested that command for every fetched base branch.